One action in claude.ai's **Security Center** (the Security posture page) removes a comment with no way to reverse the loss, and holding a higher role offers no protection from it. An Owner loses the text just as a member with the custom role setting **Can manage** does. The action is clearing an attestation, which always takes that attestation's comment with it.